Suppose a team estimates its Claude API spend from the token count of one request, then finds the actual monthly bill doesn't match. The likely cause is conversation history that grew across multiple turns, which the single-turn calculation left out. Catching this gap is the purpose of the baseline sanity check, in which an estimated baseline cost is compared with a known monthly bill whenever one is available.